**Does an event showing up in the Activity Feed mean I can also fetch the related content from the Compliance API?**

Not necessarily, since the two parts of the Compliance API cover different ground. The Activity Feed surfaces administrative and resource events organization-wide. The content endpoints are narrower and serve Claude Enterprise data only. Those endpoints cover:

- chats
- files
- projects and project attachments
- local session transcripts (sessions on users' machines)
- remote session transcripts (sessions in the cloud)

Anything outside Claude Enterprise isn't available from those content endpoints. Prompt text and model responses from Claude Console are one example, apart from a flagged message that the Safety Cases API returns.